NumbersGame MCP, a Claude marketplace plugin for QuickBooks Online and Xero, pulls the standard financial reports into Claude. Its listing names the P&L (profit and loss statement), balance sheet, cash flow, trial balance, general ledger, AR and AP aging (accounts receivable and accounts payable), and transaction lists. From a total in one of these reports, a user can drill straight into the transactions behind it.